**Q: So if my segment happens in the same room as the selfie, I shouldn't describe the room at all?**

Correct. The QuickDesign skill calls this the setting-lock principle: when a video segment takes place in the same setting as the uploaded avatar photo, the prompt should not re-list scene tokens, meaning descriptions of the surroundings. According to the skill, `nano-banana-2` reads wording such as "cream walls, plant in corner, framed art on the wall, soft natural daylight" as a fresh scene description and re-paints those elements, even when the photo already shows them. Drift then accumulates. Telling the model to keep the room and lighting unchanged from the photo is fine, and the skill's own example prompt does so.